Free-to-read data for a dynamic workflow run in Claude Managed Agents (beta) comes in three parts, none of which needs a paid turn. A dynamic workflow is the plan an agent writes for a run, and threads are the context-isolated event streams that carry out its pieces.

- **Phases:** listed in the run's `workflow_run.created` event.
- **First inputs:** one per thread, showing what that thread was initially given.
- **System prompts:** the `system` of every agent that the workflow itself defined.

The workflow's own text is not among them. Getting it means asking the agent, which is paid.